**One worker went off track. What instructions did it get?**

*I'm new to Claude Managed Agents. A dynamic workflow run split my job across threads, and one returned something odd. I assumed the instructions it received are hidden from me. Are they?*

They are readable through the API (beta). A thread is a context-isolated event stream with its own conversation history, and two things show what the workflow gave it:

- **System prompt:** for an agent that the workflow defined, read the `system` on the thread's `agent`.
- **First input:** this is an `agent.thread_message_received` event, and it sits on that thread's own stream.

The `system` route applies to agents the workflow defined. These two items cover what each thread was handed; the workflow text as a whole is returned on no stream or endpoint.